What happens to a Claude API request from an organization that has no capacity commitment? The API queues it on equal terms with other requests and serves it with best-effort availability. That default treatment is called the standard tier. It differs from Priority Tier, whose requests go ahead of all others but which only organizations with an existing commitment can use. Both belong to the legacy service tiers feature.